**Tidying file names before the team joins: harmless?**

*I'd like `environments/cloud.yaml` to become `environments/review.yaml`. I figure `ant apply` follows the rename, the way git does.*

It won't follow it. `ant apply` in the `ant` CLI records each Claude API resource in `claude-lock.json` under the file that created it, so `review.yaml` declares a new environment. The one created from `cloud.yaml` isn't renamed. It stays in place, as the resource of any deleted file does, until you prune:

```bash
ant apply --prune .
```

That run archives the old environment. If you rename a skill instead, pruning deletes the old skill rather than archiving it. Update any file that points at the old path too, such as a deployment's `environment_id: ../environments/cloud.yaml`, because a path that matches nothing is an error.